Earlier in the day, game developer Mei asked Claude in a cloud session to keep an eye on her GitHub pull request and fix whatever broke. In the afternoon she commented on the pull request to bring in her team's usual Claude helper, and it didn't start.

That helper is PR Steward, a Claude Code feature. It doesn't start on a pull request that another Claude session in the same Claude organization is already watching, and a cloud session with auto-fix on is one example of such a session. The other session can be anywhere in the organization, so it isn't necessarily her own.

To hand the pull request over, Mei turns off auto-fix in that session and then comments again:

```
@claude steward
```

The `claude-pr-steward-watching` label is what she should look for afterward.